**The authorization server has its route: one question remains**

An OAuth authorization server that is internal, or that blocks Anthropic by source-IP allowlist, is already routed on your Claude Enterprise MCP tunnel. The standard custom connector steps are usable only if split metadata is published and the new MCP server's `/.well-known/oauth-protected-resource` names that route's hostname in `authorization_servers`. A missing hostname can break sign-in and is fixed by editing the document. Where no split metadata exists, the standard steps give way to setting the **Tunnel OAuth configuration**.